Omar administers GitHub for a publishing company and is about to save a token that Claude's sessions will use. He worries that a session might delete a repository or invite an outsider with it.

On github.com's REST API, the self-hosted Agent Proxy (public beta) refuses known requests from Claude Code sessions that use a saved credential to:

* get a token or secret
* delete a repository or organization
* grant lasting access, which includes adding a key, adding a person and transferring a repository

The refusals cover known requests of these kinds, and they apply to github.com's REST API. Omar's company also keeps code on a second git host. There, his own rules and the token's own permissions are what limit the credential, so he writes those rules and scopes that token narrowly.